**Copying the cluster's address without altering it**

A veterinary clinic's appointment assistant runs on EKS. Its developer has to tell Anthropic which cluster signs the pod's tokens, and wonders whether to tidy up the long URL or supply keys by hand.

In Workload Identity Federation (WIF), that record is a federation issuer. EKS issuers expose a public JWKS (signing key) endpoint, so discovery mode is the right setting. Look up the URL first:

```bash
aws eks describe-cluster \
  --name <cluster-name> \
  --query "cluster.identity.oidc.issuer" \
  --output text
```

Then register it in the Claude Console wizard or through the Admin API:

```json
{
  "name": "prod-eks-uswest2",
  "issuer_url": "https://oidc.eks.us-west-2.amazonaws.com/id/6FA42E7BFDE8549CB...",
  "jwks": { "type": "discovery" }
}
```

Leave the URL unedited, since `issuer_url` has to match the token's `iss` claim exactly. Every EKS cluster has a unique OIDC issuer, so each cluster the clinic runs needs an issuer registration of its own.